Sunil administers his lab's LIMS and has had imports fail because a converted file was malformed. He asks whether anything checks a file before it reaches him, and whether a new file can be compared with one he already trusts.

The instrument-data-to-allotrope skill, part of the bio-research plugin in Anthropic's anthropics/knowledge-work-plugins repository, tells Claude to always validate Allotrope Simple Model (ASM) output before delivering it to the user. The validator is a script with three shown invocations:

```bash
python scripts/validate_asm.py output.json
python scripts/validate_asm.py output.json --reference known_good.json  # Compare to reference
python scripts/validate_asm.py output.json --strict  # Treat warnings as errors
```

The first line is the basic check. Adding `--reference known_good.json` compares the output to a reference file, which answers Sunil's second question if he supplies a file that he trusts. Adding `--strict` treats warnings as errors when stricter validation is needed.